A two-person studio sells three small apps built on the Claude API: a bedtime-story generator, a plant-care advisor and a resume polisher. The founders want to decide which app to keep investing in, but their spending arrives as a single lump.

On Claude Platform, they can create one workspace for each project or product. Workspaces organize API usage within an organization while billing and administration stay centralized, and each product's usage and costs are then tracked separately. Each app gets a Developer API key scoped to its own workspace, and such a key can only access resources in that workspace. To compare the three apps, the founders query the Usage and Cost Analytics API, which tracks usage and costs by workspace and identifies each one by its `wrkspc_` ID.